**We already turned on HIPAA for chat. Does that mean we have the configuration for Cowork too?**

*Asked by an admin who assumes it carries over:* Our Claude Enterprise org enabled HIPAA for chat only a while back, so I figured Cowork was covered the same way.

It isn't. An organization that enabled HIPAA for chat only has neither of the two configurations that matter for Cowork (local mode), which is Cowork running locally in Claude Desktop. Those two are the unified HIPAA configuration and the earlier HIPAA configuration for Claude Code (local mode) and Cowork (local mode), which some organizations have instead of the unified one. The steps for preparing members' computers to run Cowork (local mode) apply under either of them. With a chat-only setup, you have neither one in place.